A fact-checking assistant for a podcast network is meant to look up guests' claims online and read the pages it finds. On the network's self-hosted Claude Managed Agents server it can't do either, and the developer is about to write his own scraper.

The missing step is a server setting. Agents on a self-hosted Claude Managed Agents server can search or fetch only once web tools have been turned on for that server. He also needs to know which inference provider the server uses, because the provider decides which web tools exist at all. The provider matters in a second place too: when he defines the agent, setting its model, system prompt and versions, some of the fields depend on the inference provider. He checks the provider first, turns on web tools, and designs the assistant around the tools available there.